**Instructions that Claude Code keeps in every request**

Some instructions need to be in front of Claude from the first message to the last, for example "Use pnpm, not npm. Run tests before committing." Claude Code handles this by reading certain files when a session begins and including their content in all requests afterward. Those files are the CLAUDE.md files at three levels: managed, user, and project.